Suppose a product-listing extractor built on the Claude API's structured outputs receives JSON that ends partway through a field. One cause is the token limit: the response then carries `stop_reason: "max_tokens"`, and raising `max_tokens` is the fix. A different surprise is a reply that does not follow the schema because Claude declined the request on safety grounds. That case is labeled `stop_reason: "refusal"`. Structured outputs give valid, parseable JSON only for a response that finishes normally, and neither of these stop reasons qualifies.